`ttlMs` in the Model Context Protocol (MCP), specification version 2026-07-28, is a freshness hint rather than a guarantee. The field gives a time-to-live in milliseconds on a cacheable result, and servers MAY change the underlying data before that time runs out. What the value tells a client is how long it can reasonably skip re-fetching. It makes no promise that the data will stay the same for that period.